**`archived_at`, `created_at` and `updated_at`**

`archived_at` is the attribute that marks archived accounts in the `anthropic_service_accounts` data source of the Anthropic Terraform provider: if it is set, the service account is archived. Two related attributes sit beside it on each entry of `items`. `created_at` gives when the service account was created, and `updated_at` gives when it was last updated. All three are read-only Strings.